Microsoft Foundry has two hostings, and each has its own model list for effort, the parameter that governs Claude's token spending. Microsoft Foundry (hosted on Anthropic) lists 18 models. Microsoft Foundry (hosted on Azure) lists only Claude Opus 5.5, Claude Opus 5, Claude Opus 4.8, Claude Sonnet 5.6, Claude Sonnet 5.5, Claude Sonnet 5 and Claude Haiku 5.5. In both hostings, effort is listed for the Messages API only, not for Managed Agents.